Web search, retrieval (RAG and MCPs), and tool use are the product features that address the limits of an AI model's knowledge. Claude Academy's AI Capabilities and Limitations course explains that they exist specifically to patch knowledge gaps. A model otherwise knows only its training data, frozen at the knowledge cutoff, and each of these features gives it access to information it was never trained on.